`NobodyHardDeletesSlabVersions`, the bucket policy statement that denies permanent version deletes under `slab/`, has no counterpart for other prefixes in a customer-owned Amazon S3 bucket for Enterprise Frontier Safeguards (EFS, in beta). The media-erasure role can permanently delete object versions under `media/`. The transcripts and review roles can permanently delete Transcripts, Safety Cases, summaries and Safety Notices. Those two roles can't permanently delete your team's responses.